After running `/code-review` on a payments refactor, a backend engineer has seven findings spread over three files. He agrees with everything still on the list and doesn't want to paste each finding back into the chat.

His session in the Code tab of Claude Desktop is local, so the findings appear as a **Code review** card, grouped by file. Clicking **Apply fixes** on that card asks Claude to fix the findings that remain open.

The card appears in local, SSH, and WSL sessions. In other sessions, such as cloud sessions, he can ask Claude in the prompt box to fix what the review found, which works in any session.